Developers who relied on faster output from Claude Opus 4.6 were directed on May 28, 2026, to move to Claude Opus 4.8 or Claude Opus 4.7. The reason was the deprecation of fast mode for Claude Opus 4.6, which left about 30 days before removal. Platform mattered when picking Claude Opus 4.8 as the replacement: its fast mode arrived as a research preview limited to the Claude API.